Before an engineer begins platform setup for Enterprise Frontier Safeguards (EFS) on Claude models on Google Cloud (Google managed), four tools should be on hand. EFS is in beta, and a platform is a company serving Claude to its own end customers from a Google Cloud project. A Terraform release older than 1.9 falls short, since the minimum is 1.9. The remaining three are `jq`, the `ant` CLI, and the gcloud CLI after signing in through `gcloud auth login`.